During a weekend hackathon, a team building a board-game rules explainer wants a record of each Claude request to scroll past in the terminal. They have been wrapping calls in a homemade logging decorator and keep forgetting to apply it.

OpenTelemetry tracing in the Anthropic Python SDK covers this with a console exporter. A span is the record of one operation, and a tracer provider with a console exporter attached prints each span:

```python
from anthropic import Anthropic
from opentelemetry import trace
from opentelemetry.sdk.trace import TracerProvider
from opentelemetry.sdk.trace.export import ConsoleSpanExporter, SimpleSpanProcessor

provider = TracerProvider()
provider.add_span_processor(SimpleSpanProcessor(ConsoleSpanExporter()))
trace.set_tracer_provider(provider)

message = Anthropic().messages.create(
    model="claude-opus-5-6",
    max_tokens=1024,
    messages=[{"role": "user", "content": "Hello, Claude"}],
)
```

`TracerProvider` is imported from `opentelemetry.sdk.trace`, and the processor and exporter both come from `opentelemetry.sdk.trace.export`. The `set_tracer_provider` line must run before the first call to be traced; after it, a plain `Anthropic()` client needs no decorator.